Claude Tag settings call for a change when one of four needs comes up. Claude must be on or off in one Slack channel. A workspace's channels should all behave the same. Each channel must be approved before Claude answers in it. Or the Slack configuration lives in a repository. The Claude Tag API (beta, Claude Enterprise organizations only) makes such changes, but an organization that already uses Terraform should manage Claude Tag with Terraform instead.